A data engineer named Lena asks Claude Code to migrate six reports to a new schema, and she also has a long test command running in the background. She has two questions: how far along is Claude's plan, and is that test run still going? She opens the checklist under her prompt and can't find the test command in it.

Claude Code answers those questions in two different places. The task list is Claude's to-do checklist. It holds the items Claude created to plan multi-step work, each with an indicator for pending, in progress, or complete. `Ctrl+T` toggles it, and it fills only in sessions that have the task-tracking tools.

The background-task view is separate from that checklist. To see running shells and subagents, including her test command, Lena runs:

```
/tasks
```